**MongoDB Atlas as the system of record for a Claude Managed Agent**

MongoDB Atlas does two jobs in the Claude Cookbook fraud-review example for Claude Managed Agents, published June 22, 2026. It is the retrieval store that the agent searches, and it is the system of record, meaning the operational database where outcomes are kept. Everything the agent did during a run is durable in the same Atlas cluster it retrieved from: case statuses, verdicts, audit events and mandate receipts. The read side and the write side therefore share one engine, one query language and one `pymongo` connection, controlled by the developer's application.